**No Events tab although the server declares Events**

A server can declare the Events extension in `initialize` and still get no **Events** tab in the MCP Inspector. The cause to check is the connection's protocol era, since Events is limited to the modern era (MCP revision 2026-07-28). On a legacy connection, which is the Inspector's default setting, the declaration changes nothing: the tab stays absent and the Inspector issues no `events/*` request.